A developer building a property listing assistant exports fresh temporary AWS credentials, yet his calls to Claude through Amazon Bedrock still seem to run with the permissions of an old experiment. His shell profile contains a forgotten `AWS_BEARER_TOKEN_BEDROCK` line.

SDK clients for Claude in Amazon Bedrock (`bedrock-mantle`) look for credentials in a fixed order:

1. Credentials passed when the client is created.
2. The `AWS_BEARER_TOKEN_BEDROCK` environment variable, which holds a bearer token (an Amazon Bedrock API key).
3. The client's AWS credential chain, which includes `AWS_ACCESS_KEY_ID`, `AWS_SECRET_ACCESS_KEY` and `AWS_SESSION_TOKEN`.

He passed nothing at creation, so the leftover token took priority over his new keys. Removing it from the profile and the current shell lets the client fall through to the AWS credential chain:

```bash
unset AWS_BEARER_TOKEN_BEDROCK
```